**Monitor, LSP server, workflow: definitions for `reach`**

Monitors, LSP servers, and workflows each make a plugin version `privileged` in the `reach` field of the Claude Enterprise Plugins API, unless the version is `remote`.

- **Monitor:** a background command that keeps running during a session. A `monitors/monitors.json` file counts.
- **LSP server:** a Language Server Protocol server. A `.lsp.json` file at the plugin's root counts.
- **Workflow:** a script that Claude Code can run. Any file in a root-level `workflows/` folder counts.